# Four anti-patterns when tuning thinking on Claude Sonnet 5.5

Effort is the Claude API setting that mainly governs how much Claude Sonnet 5.5 thinks, and with that its quality, latency and cost. Each pattern below looks sensible and misfires.

## The inherited level

A config file carries over the effort value chosen for Claude Sonnet 5. The levels were recalibrated for Claude Sonnet 5.5, so the same name buys a different amount of thinking. Replace the inherited value with the result of a fresh sweep on your evals.

## The polite request

The system prompt says to think less. Claude Sonnet 5.5 doesn't reliably cut its thinking in response; a lower effort level does. Check the side effects in agentic work: at `low` the model can skip verifying a change, and at `low` and `medium` it more often stops to check in before a long task is complete.

## The impossible pairing

A request combines `xhigh` or `max` effort with this setting, which runs the model without up-front thinking:

```text
thinking: {"type": "between_tools"}
```

Those two levels don't accept `between_tools`, and the request returns a 400 error, so up-front thinking can't be switched off there. Thinking and replies also grow much longer at `xhigh` and `max`. Keep them for work where you have measured a quality gain.

## The flipping field

A router rewrites the top-level `effort` value from one request to the next. Every such edit invalidates the prompt cache. A per-message effort change, which is in beta, keeps the cache and holds for all later turns until another change replaces it. It needs adaptive thinking: under `between_tools`, a per-message change to a different level returns a 400 error.